Help desk staff at a public library want their shared-browsing console ready as soon as they open the page, with no extra button. Ravi, the library's web technician, is writing the script.

The agent portal example in the Cobrowse get-started guide of the partner-built Zoom plugin for Claude does this with a `connectAgent()` function called on page load. It POSTs JSON with `role: 2`, the agent role, to the developer's token service, then uses the returned JSON Web Token to set the iframe source:

```javascript
async function connectAgent() {
  try {
    const response = await fetch("https://YOUR_TOKEN_SERVICE_BASE_URL", {
      method: "POST",
      headers: { "Content-Type": "application/json" },
      body: JSON.stringify({
        role: 2,
        userId: "agent_" + Date.now(),
        userName: "Support Agent"
      })
    });
    const { token } = await response.json();
    const iframe = document.getElementById("agent-iframe");
    iframe.src = `https://us01-zcb.zoom.us/sdkapi/zcb/frame-templates/desk?access_token=${token}`;
  } catch (error) {
    console.error("Failed to connect agent:", error);
  }
}

connectAgent();
```

Ravi replaces the placeholder URL with his own service's address.